**Quoting and attribution of messages between Claude Desktop sessions**

Quoting and attribution is one of the safety behaviors Claude Code applies across sessions in the Claude Desktop Code tab. Each incoming message is quoted and attributed to the session that sent it. When Claude acts on such a message, it still follows the permission settings of the receiving session.